Returning tool results is enough to end a one-turn system instruction, even if the person has typed nothing new. In the Claude Messages API, `tool_result` blocks travel in a `role: "user"` message, and any user message located later in `messages` stops the instruction's text from reaching the model. This rule governs `role: "system"` messages set to `clear_at: "next_user_message"`, known as turn-scoped, which are in beta and need the `mid-conversation-system-clear-at-2026-08-21` header.